**I always figured a Claude model string was just a name you copy and paste, nothing to learn. Then a teammate asked whether ours was "an alias or a snapshot" and I had no answer. Is that written up anywhere?**

It is. The Claude Platform documentation has a page called "Model IDs and versioning" at https://platform.claude.com/docs/en/about-claude/models/model-ids-and-versions, and it explains how model IDs, aliases, and pinned snapshots work. Your teammate's question falls squarely within those three topics.

The model ID is the string that identifies a model on a given platform, and it can vary from one platform to another. Claude Mythos 5, which is limited to organizations verified through Anthropic's verification programs, shows this: its ID is `claude-mythos-5` on the Claude API and Microsoft Foundry, but `anthropic.claude-mythos-5` on Amazon Bedrock.